**Onboarding the first teammate with a MacBook**

A crossword-publishing team has a setup guide for its clue-checking agent. A new developer on macOS stalls at step two, where `mkdir` fails to make the folder the guide names.

The folder is `/workspace`, the working directory for the team's self-hosted Claude Managed Agents (beta) worker, and it has to exist before the worker starts. On macOS the root volume is read-only, so `mkdir` can't create it there. The substitute is `~/workspace`.

A second trap follows. The SDK doesn't expand `~`, so the tilde form shouldn't go into the code. After creating the directory, print its full path:

```bash
echo ~/workspace
```

Whatever that command prints replaces `/workspace` in the worker's configuration, which in the Python SDK is the `workdir` argument of `EnvironmentWorker`. The team's guide gains a macOS note covering both points: create `~/workspace`, and pass its full path.